**The Fixed Outline of a Generated Clinical Protocol**

Anthropic's anthropics/healthcare GitHub repository contains a Claude Code skill named clinical-trial-protocol, which drafts preliminary protocols for drug and device trials. Step 2 of the skill, the protocol foundation step in the file `02-protocol-foundation.md`, produces a title page and Sections 1 through 6. It also gives Claude a table of contents to use exactly as written.

That outline opens with an unnumbered Statement of Compliance. Eleven numbered sections follow: 1 Protocol Summary, 2 Introduction, 3 Objectives and Endpoints, 4 Study Design, 5 Study Population, 6 Study Intervention, 7 Study Intervention Discontinuation and Participant Discontinuation/Withdrawal, 8 Study Assessments and Procedures, 9 Statistical Considerations, 10 Supporting Documentation and Operational Considerations, and 11 References.

For the Statement of Compliance, the target length is about 50 lines. Claude is told to pick one of two template statements and to declare that the trial will comply with the protocol, with International Conference on Harmonisation Good Clinical Practice (ICH GCP), and with applicable state, local and federal regulatory requirements.

Section 1 is divided into 1.1 Synopsis, 1.2 Schema and 1.3 Schedule of Activities (SoA). The Introduction moves from 2.1 Study Rationale to 2.2 Background and then 2.3 Risk/Benefit Assessment, whose three parts treat known potential risks, known potential benefits, and the assessment of potential risks and benefits.

Four headings make up Study Design: Overall Design, Scientific Rationale for Study Design, Justification for Dose, and End of Study Definition. Study Population has five: Inclusion Criteria, Exclusion Criteria, Lifestyle Considerations, Screen Failures, and Strategies for Recruitment and Retention.

The skill's README warns that its protocols are preliminary and do not constitute official FDA or IRB (Institutional Review Board) determination or approval.